**Worked example: a team's first months with the Claude apps gateway `setup.sh` script**

A platform team runs Claude apps gateway on ECS Fargate so that developers' Claude Code sessions reach Amazon Bedrock through a private endpoint. They use `setup.sh` from the `examples/gateway/aws` bundle in `anthropics/claude-code`, after reviewing it, because the bundle is a working example and not a supported production deployment.

**First run.** The team has not yet created an ACM certificate or stored the Okta OIDC client secret in AWS Secrets Manager. The script skips the ECS and Application Load Balancer deploy, lists the missing inputs, and prints the `create-secret` command. They create both items and re-run. This time the script completes and prints the remaining manual steps.

**Rollout.** The gateway is up, but `/login` cannot reach it until developer machines know its URL. The team pushes the full managed settings snippet to each device with mobile device management (MDM), including `forceLoginMethod`, `forceLoginGatewayUrl` and the `parentSettingsBehavior: "merge"` opt-in.

**A config change.** Later the service runs three tasks, and someone edits `gateway.yaml`. The `Dockerfile` copies that file into the image together with the `linux-x64` binary and the RDS certificate bundle, so the edit needs a rebuild under a new tag. `setup.sh` derives the tag from a hash of the file. No secret values enter the image this way, since credentials resolve at boot through `${VAR}` expansion. Before re-running the script, the team sets the `DESIRED_COUNT` variable to 3. Without it the task count would reset to 1.

**An AWS CA rotation.** The script fetches the RDS certificate bundle only when it is absent. The team deletes the old copy from the build context and rebuilds under a new tag.